**`items.capabilities.effort`**

The `effort` object in the Anthropic Terraform provider's `anthropic_models` data source describes a model's effort (`reasoning_effort`) support and its available levels. It contains a read-only Boolean, `supported`, that says whether the model supports the capability, along with five nested attributes, one for each effort level: `low`, `medium`, `high`, `xhigh` and `max`.

```
items.capabilities.effort
  supported  (Boolean)
  low        (Attributes)
  medium     (Attributes)
  high       (Attributes)
  xhigh      (Attributes)
  max        (Attributes)
```